**An endpoint that looks missing without its beta header**

A call to `GET /v1/organizations/connector_requests/{directory_connector_id}` on the Claude API can come back with `404` as though the path were not real. One cause is an omitted beta header. This endpoint, Get Connector Request, reads members' requests for a directory connector and sits in the beta Connectors API for Claude Enterprise organizations. A request lacking the header is treated exactly as if no such endpoint existed. With curl, the header that each request must carry is added as follows:

```bash
-H 'anthropic-beta: ce-connectors-2026-09-16'
```